**Worked example: mapping a feature list to Zoom Video SDK Windows callbacks**

Suppose a developer is planning a Windows app on the Zoom Video SDK and must decide which methods of `IZoomVideoSDKDelegate`, the SDK's event interface, need real logic. The developer works through four features using the Windows API reference of the partner-built Zoom plugin in Anthropic's knowledge-work-plugins repository.

The first feature is streaming. Live stream status arrives in `onLiveStreamStatusChanged`. Incoming live streams have five callbacks of their own, and the status response is the one with a different shape:

```cpp
virtual void onBindIncomingLiveStreamResponse(bool bSuccess, const zchar_t* strStreamKeyID) = 0;
virtual void onUnbindIncomingLiveStreamResponse(bool bSuccess, const zchar_t* strStreamKeyID) = 0;
virtual void onIncomingLiveStreamStatusResponse(bool bSuccess,
                                                IVideoSDKVector<IncomingLiveStreamStatus>* list) = 0;
virtual void onStartIncomingLiveStreamResponse(bool bSuccess, const zchar_t* strStreamKeyID) = 0;
virtual void onStopIncomingLiveStreamResponse(bool bSuccess, const zchar_t* strStreamKeyID) = 0;
```

Control features come second. For cameras, the developer notes `onCameraControlRequestReceived`, which supplies an `IZoomVideoSDKCameraControlRequestHandler*`, and `onCameraControlRequestResult`, which supplies `pUser` and `bool isApproved`. For remote control the list is `onRemoteControlStatus`, `onRemoteControlRequestReceived` with its `IZoomVideoSDKRemoteControlRequestHandler*`, and `onRemoteControlServiceInstallResult(bool bSuccess)`.

Third, the app invites people by phone, so `onInviteByPhoneStatus` and `onCalloutJoinSuccess` join the list.

The fourth feature is file exchange, reported by `onSendFileStatus` and `onReceiveFileStatus`; both pass a `const FileTransferStatus& status`.

Callbacks for features outside this plan still need definitions, because they are pure virtual. In this app, empty bodies go to `onAnnotationHelperCleanUp`, `onAnnotationPrivilegeChange`, `onAnnotationHelperActived`, `onMultiCameraStreamStatusChanged`, `onCallCRCDeviceStatusChanged` and `onVideoAlphaChannelStatusChanged(bool isAlphaModeOn)`, among others.